**Migrating from `disableDeploymentModeChooser` in Claude Desktop. What's the equivalent, and which wins if both are set?**

Use `deploymentMode`, which replaces it on third-party (3P) deployments. Where `disableDeploymentModeChooser` was `true` to hide Claude.ai sign-in, set `3p`:

```json
{
  "deploymentMode": "3p"
}
```

With both keys present, a `deploymentMode` of `3p` or `1p` wins over `disableDeploymentModeChooser`. The two also differ in who can alter them: a bootstrap server can change `disableDeploymentModeChooser` but not `deploymentMode`, which is set only in an MDM profile or the local configuration file.

Versions before Claude Desktop 4.16336.0 do not read `deploymentMode`. Name a connection too, because `3p` with no connection opens Claude.ai sign-in.